After looking over ride prices in a conversation with Claude, a sales representative in Dallas has settled on a car to his client's office. His question is where the order actually gets placed: inside the chat, or somewhere else.

With the Uber plugin for Claude, the booking is finished in Uber's own app. The plugin supplies fare and time estimates and lets users jump directly into booking the trip in the Uber app. Its marketplace listing states that "all ride requests are handed off to the official Uber app to be completed securely". The representative therefore compares estimates in Claude, moves from there into the official Uber app, and completes the ride request in that app.